A freelance developer is building two small tools for a client that uses Zoom Phone. One lets each salesperson adjust their own phone setup, and the other lets the office manager change settings for everyone. She needs to know which permission each tool should request.

The answer is in the classic OAuth scopes reference of the Zoom plugin's oauth skill, found under partner-built/zoom-plugin in the anthropics/knowledge-work-plugins repository. An OAuth scope is a named permission that an app requests. The reference describes `phone:write` as "View and manage your phone information" and `phone:write:admin` as "View and manage all users' phone information". The salesperson's tool fits `phone:write`, since it concerns one person's own phone data. The office manager's tool reaches across all users, which matches the wording of `phone:write:admin`.